**Question.** Ruby, Claude streaming, tools enabled. Which event class carries the tool's arguments, and what's the field?

**Answer.** The class is `Anthropic::Streaming::InputJsonEvent`, and the field is `partial_json`. With the Anthropic Ruby SDK, open a new stream through `client.messages.stream` with `tools:`, loop over its events, and test each one's class:

```ruby
stream.each do |event|
  print(event.partial_json) if event.is_a?(Anthropic::Streaming::InputJsonEvent)
end
```

The `is_a?` check matters because `stream.each` yields the raw events plus helper events, and only this class is wanted here. Each `partial_json` value is a fragment of the tool input, not the whole thing. For the parsed input, read `block.input` from the `:tool_use` blocks in `stream.accumulated_message.content`.